Fatima supports a documentation team whose folders have spaces in their names. Her Claude Code plugin's config also stores an error message with a colon in it and a text-matching pattern full of brackets, and she wants these to survive her bash script intact.

The plugin-settings parsing guide, part of the plugin-dev toolkit in anthropics/claude-plugins-official, warns that values with special characters need careful handling. Its examples from the YAML frontmatter of a `.claude/plugin-name.local.md` file are:

```yaml
message: "Error: Something went wrong!"
path: "/path/with spaces/file.txt"
regex: "^[a-zA-Z0-9_]+$"
```

The guide's rule is to always quote shell variables when using them. After pulling a field out of `FRONTMATTER`, the variable holding the block between the `---` lines, the script uses the result inside double quotes:

```bash
MESSAGE=$(echo "$FRONTMATTER" | grep '^message:' | sed 's/message: *//' | sed 's/^"\(.*\)"$/\1/')

echo "Message: $MESSAGE"  # Quoted!
```